**Q: Is there something like `tail -f` for a Claude Managed Agents session? I'd like to see what the agent is doing while it's still working.**

Yes, the `ant` CLI has a streaming command for session events:

```bash
ant beta:sessions:events stream \
  --session-id session_01JZCh78XvmxJjiXVy3oSi7K \
  --format jsonl
```

It writes each event to stdout as the event arrives, so you can watch the session while it runs. Replace the `--session-id` value with the `id` that `ant beta:sessions create` returned for your session. Note the difference from the sibling command `ant beta:sessions:events list`: that one suits reading the conversation once the agent has replied, whereas `stream` is for following a session in progress.